**Q: I thought `availableModels` locked everything down, yet someone chose Default in Claude Code's `/model` picker and got a model that isn't on our list. How?**

The `availableModels` allowlist limits the models that people can name. With the default prefix matching, the **Default** option can still resolve to a model outside it. Close the gap by setting the Boolean `enforceAvailableModels` to `true`, which makes a non-empty allowlist apply to **Default** as well. Its default value is `false`, and with that value the key doesn't change how **Default** resolves. It has no effect when `availableModels` is unset or empty, and it requires Claude Code v2.1.175 or later.